A fitness coach wants three talking-head segments with the same voice throughout and isn't sure which video engine to use. When more than one model is viable, the QuickDesign skill (anthropics/claude-plugins-community) has Claude present a model picker through the `AskUserQuestion` tool, with the header `Model`.

Its recommended option is Seedance 2.0 R2V, described as offering reference labels, an `audio_urls` voice lock and a 4-15s grid at ~480 credits per 12s; the skill makes it the default for multi-segment UGC. Sora 2 i2v, the skill says, has cleaner native audio but no `audio_urls`, so the voice will drift between segments; it runs 4/8/12s only, at ~700 credits per 12s. Kling 2.1 Standard is the cheapest path, limited to 5 or 10s, so the script needs splitting, and it has no reference grammar.